Working with folders of meeting notes from inside Claude relies on five tools. Three act on folders themselves: `list_meeting_folders`, `create_folder` and `update_folder`. The other two concern which notes a folder holds: `add_note_to_folder` and `remove_note_from_folder`. These are the folder tools of the Granola plugin, as shown in its Claude Marketplace listing, and they apply to folders in Granola, the AI notepad for meetings.